**Q: Claude Opus 5, want thinking off. Can I just leave the `thinking` param out?**

No. Claude Opus 5 has thinking switched on by default, so a Claude API request with no `thinking` field runs adaptive thinking. To turn thinking off you have to say so explicitly:

```json
"thinking": {"type": "disabled"}
```

Whether Claude Opus 5 accepts that setting depends on the request's `effort` level. At `high` or any lower level it goes through. At `xhigh` or `max` the combination returns a 400. If you hit that error, either bring `effort` down to `high` or below and keep thinking disabled, or keep the higher effort and remove the `disabled` setting, which leaves adaptive thinking running.